Dev, a newly promoted team lead at a design studio, types "what should I do today?" into Claude Cowork and isn't sure what a better request would look like. He wants urgent problems, deadlines and blocked colleagues in one short read, plus a recap at night.

Claude Academy's "Daily bookends" use case suggests this prompt, run with a Daily folder as the working folder:

```
Run my morning briefing. Tell me what's on fire, what's due, who's waiting on me, and the three things I should do first. Keep it under a page. Tonight I'll ask you to run /update and you'll write the wrap: what got done, what slipped, and what tomorrow opens with.
```

The /update skill named in it ships with the Productivity plugin for Claude Cowork, though the prompt works without that plugin.